**Sessions with no general-purpose subagent**

When Claude calls Claude Code's Agent tool without naming a type of subagent, the call falls back on the general-purpose subagent. Some sessions don't have one. All built-in subagents are gone in non-interactive mode if the environment variable `CLAUDE_AGENT_SDK_DISABLE_BUILTIN_AGENTS=1` is set. The fallback is also unavailable if the session's main-thread agent restricts subagents with a `tools: Agent(...)` allowlist that omits `general-purpose`. In either setup, an Agent call that names no type fails with `subagent_type is required`.